A chat panel in the Claude Code extension may not match the design that first-time installs get by default in desktop VS Code, as of v2.1.339. For example, your panel might look different from one on a colleague's fresh desktop install. To switch your panel to that default design, enable the extension's setting called **New Look**.